**Emptying a MongoDB collection before loading RAG data**

To start a retrieval-augmented generation (RAG) knowledge base without leftover records, clear the collection first and ingest afterward. That is the order followed in the Claude Cookbook's Python tutorial on building a RAG system with Claude and MongoDB (March 6, 2024). The clearing step is destructive: it wipes out all records that the collection holds at that moment, so check which collection the variable points to before running it. The PyMongo method that does this is `delete_many`, called with an empty dictionary:

```python
# To ensure we are working with a fresh collection
# delete any existing records in the collection
collection.delete_many({})
```